**Q: Since we route Claude Desktop through our own cloud provider, nothing at all goes to Anthropic, right?**

Not quite. By default, Claude Desktop on third-party (3P) sends crash reports and product analytics to Anthropic. That telemetry contains no prompt content and no response content, and you can disable it fully via managed configuration. The model traffic is a separate matter: inference goes to the provider your organization configures, and how data is handled at that inference endpoint depends on which provider you chose. To stop the crash reports and analytics, change the managed configuration; to understand how prompts are handled, look at your provider.